An enrollment made by the parent AWS Organization can pass Enterprise Frontier Safeguards (EFS) and Enterprise Data Controls down to a platform's account. A company offering EFS to its end customers on Amazon Bedrock blocks this with an explicit opt-out, keeping in mind that the account could lose zero data retention as a result. The opt-out is `put-trusted-access-program-account-enrollment` with `--opt-in disabled`, shown here for EFS:

```bash
aws bedrock put-trusted-access-program-account-enrollment \
  --program-identifier anthropic-efs \
  --opt-in disabled \
  --region us-east-1
```

The company runs it a second time with `anthropic-edc` as the identifier for Enterprise Data Controls.